Attribution with Claude API user profiles has two parts, and together they form the first setup step. You create a user profile for each end customer, a customer who uses Claude through your product or platform. You then include that profile's ID, which Anthropic assigns at creation, on every request that you make for that customer. The rule is one profile for each end customer and the ID on each of their requests.